If an agent cannot reach an MCP tool in the Claude Managed Agents beta on Amazon Bedrock, there are two places to look, since both govern access: the session's IAM role and the authorization of the gateway serving the tool. This holds for AWS's Web Search Tool as well, which is one of the MCP tools offered this way. The service that gives agents these tools is Amazon Bedrock AgentCore Gateway.